A contractor's estimating agent splits each job among Claude subagents for framing, plumbing and electrical work. The developer intends to try another model by changing one line in the top-level config, and the logs show only the coordinator's messages.

This setup needs two checks before an eval hill-climb, the `/claude-api hillclimb` loop of changing the app and re-running a fixed eval. First, confirm that the parameters being tuned, whether model, effort or prompt, actually reach every subagent. Second, confirm that traces capture the subagents' turns.

A setting can silently fail to propagate, and then every round spent on it is a no-op. If the plumbing subagent keeps its old model, its output isn't affected by the experiment, and no error announces this. The developer's coordinator-only logs also need extending, since the subagents' turns must appear in the traces.